Why would an SDK that retries 5xx server errors for `client.Messages.New()` hold back on a call that creates a resource? The reason is duplicates: a repeat is safe only if the Claude API hasn't processed the first request. That holds when the API answered 429 Too Many Requests, and when no connection could be made, so that nothing went out. The Anthropic Go SDK therefore limits retries to those two situations for some create methods, such as the beta method `client.Beta.Agents.New()`.